**Q: I set `keybindingFlavor` in Claude Code ages ago to control word editing, and changing it does nothing now. What are the keys doing these days?**

`keybindingFlavor` stopped having any effect in Claude Code 2.1.261 (September 4, 2026). That release changed the prompt's word-editing keys to match Bash, so editing the setting won't alter them. The behavior it introduced was:

- Ctrl+W deletes back to whitespace.
- Alt+F and Alt+D stop at the end of a word.
- Punctuation separates words.

If you're used to editing a command line in Bash, these keys should feel the same at the Claude Code prompt from version 2.1.261 onward.